**We keep missing cancellation windows. I was told the renewal-watcher agent in the Commercial Counsel plugin checks daily and looks 30 days ahead. Is that how it works?**

Both numbers are off. In the claude-for-legal Commercial Counsel plugin, renewal-watcher is a scheduled agent whose default cadence is weekly, on Monday. It watches the renewal register, which is the plugin's record of cancel-by deadlines, and posts what is coming up in the next 90 days.

Urgent items get extra attention. The agent applies red-flag escalation to cancel-by windows that fall in 0–13 days.